`OTEL_LOG_USER_PROMPTS=1` makes Claude Code include user prompt content in its OpenTelemetry export. Without it, only the prompt length is recorded.

```bash
export OTEL_LOG_USER_PROMPTS=1
```

Once enabled, each `user_prompt` event carries the text twice, in `prompt` and in `prompt_text`. A collector rule that drops or masks the text by attribute name has to name both. If tracing is on, the prompt also appears in the `user_prompt` attribute of the `claude_code.interaction` span.